**Server health and usage metrics for directory connectors**

Server health and usage metrics are data that an author gets about a connector after its publication in Claude's Connectors Directory. A connector is a remote MCP server (an internet-hosted server that provides tools and data to Claude) or an MCP App. Publication happens when **Publish** is selected on the approved connector's page in the developer portal at claude.ai/directory/manage, and the metrics follow that step.